**Filing one access ticket with our cloud team. What do I list so Anthropic-managed Claude setup doesn't stall halfway?**

List three items for Claude Models on Google Cloud (Anthropic managed):

1. **On the billing account:** permission to purchase in Google Cloud Marketplace, which the subscription requires.
2. **On the project:** permission to enable services, since two services must be turned on.
3. **An IAM role that lets you open the Claude Console:** the fourth and last setup step depends on it.

Be specific about the third item. The product has three predefined IAM roles: `roles/claude.viewer`, `roles/claude.user` and `roles/claude.admin`. Only `roles/claude.admin`, granted on the project, opens the Claude Console. If the ticket comes back with `roles/claude.user`, you can send messages but can't complete that final step.